**Does the `audience` line in a federation rule mean I have to change my workflow too?**

*My colleague created the rule through the Claude Admin API and told me the GitHub side "just works." The rule has this in it:*

```python
match={"audience": "https://api.anthropic.com",
       "claims": {"repository_id": "<repo-id>", "repository_owner_id": "<owner-id>",
                  "ref": "refs/heads/main", "event_name": "push"}},
```

The GitHub side has a job to do. `match` lists what an incoming token has to carry, and `audience` is one of those conditions, alongside the claims. Your GitHub Actions workflow must therefore request `https://api.anthropic.com` as the audience when it asks for its token. Open the workflow and confirm that the audience it requests is the same value that was passed to `client.beta.organization.federation.rules.create`.